# Decision Guide: Choosing a reg-feed-watcher Starter Pack

A starter pack is a suggested initial set of regulators and commentators to watch. The Regulatory Source Catalog for reg-feed-watcher, a skill in Anthropic's claude-for-legal regulatory-legal plugin, proposes three packs according to the kind of team. All three begin with the Federal Register but filter it differently.

**Is the team an in-house privacy group covering the US and EU?** Filter the Federal Register to the FTC and HHS/OCR. Add FTC RSS, CFPB, the California AG, the California Privacy Protection Agency (CPPA) by email and a page watch on the New York AG. European coverage comes from the EDPB, the UK's ICO, France's CNIL and a page watch on DPC Ireland. IAPP and the Future of Privacy Forum (FPF) complete the pack.

**Does the in-house team handle broad commercial or regulatory matters?** Take the Federal Register for all agencies of interest, then SEC RSS, CFPB, DOJ Antitrust, DOJ Main, FCC and DOL. Follow BIS with a page watch and OFAC by email. Include the European Commission Press Corner and the UK's FCA, and add IAPP and Lexology for aggregator coverage.

**Is the focus AI governance?** Filter the Federal Register to FTC, HHS, NIST and Commerce. The remaining entries are NIST Cybersecurity RSS, the EU Commission Press Corner, EDPB, the OECD AI Observatory, the Council of Europe, IAPP, FPF, Artificial Lawyer, the California AG (marked "ADMT" in the catalog) and CPPA.

IAPP appears in every pack. EDPB, FPF, the California AG and CPPA are shared by the privacy and AI governance packs, CFPB by the privacy and commercial packs, and the Commission's Press Corner by the commercial and AI governance packs.